**Giving Claude one more tool after the conversation has begun**

An assistant on Claude Haiku 5.5, a model with preserved thinking, needs a new lookup tool several turns in. The way to add it, or to take a tool away, is through a system message (a `role: "system"` entry in `messages`) while `tools` remains as first sent. Editing `tools` directly, even just rewording a tool or letting a newly connected MCP server add to it, changes what the existing thinking was about, and that thinking then fails the Claude API's prefix check.